**What happens when you type "stop" and press Enter**

Typing "stop" followed by Enter while Claude Code is asking for approval counts as a No, and the word then shows up in the message box. The same goes for other words that are not "yes". Claude Code 2.1.359, released January 5, 2027, introduced this response, with screen reader mode excluded. It covered the permission prompts for tools and for network access.